# How to go from a webhook to the reason a scheduled run failed

An on-call alert is most useful when it says why an agent didn't start. This procedure builds one for a scheduled deployment, the Claude Managed Agents feature (beta) that launches sessions on a cron schedule and records each attempt as a deployment run.

1. **Pick the right event family.** The outcome of each scheduled run is delivered as a webhook event under Deployment run events. Lifecycle changes to the deployment, such as pausing or archiving, arrive under Deployment events. Neither follows the session's own progress, which comes from session events on the event stream or webhooks.

2. **Take the run ID from the payload.** A `deployment_run` webhook event carries it in `data.id`.

3. **Fetch that run.** Call `GET /v1/deployment_runs/{deployment_run_id}` with the ID.

4. **Read the error.** A failed run includes `error.type`, which says why session creation was rejected, and `error.message`. Typical types are `environment_archived_error`, `agent_archived_error` and `session_rate_limited_error`. Put both values in the alert text.

5. **Check whether it is a pattern.** With the Python SDK, list only the failures for the run's deployment (`client` is the Anthropic client):

```python
for run in client.beta.deployment_runs.list(
    deployment_id=deployment.id,
    has_error=True,
):
    print(run.created_at, run.error.type, run.error.message)
```

Leaving out `has_error=True` returns the full history. In that case print `run.session_id or run.error.type`, so each line shows a session ID for a success and an error type for a failure.

A rate-limited attempt is recorded without retry, and the schedule tries again at its next occurrence. An archived environment records a failed run and also pauses the deployment.